**Q: Our product manager wants shoppers to see what the assistant has noted about them, and our support team wants to fix its mistakes. Do we have to dig through chat transcripts for that?**

Use the memory store API for both. In Claude Managed Agents (public beta; the API may change before general availability), whatever the agent writes to an attached memory store is a memory document that your application can read, edit, or delete through the API. That access is how you:

- build a "What we know about you" page in your product,
- sync memories into your own database, or
- let a human reviewer correct something the agent got wrong.

Fetch the documents with their content in the Python SDK:

```python
page = client.beta.memory_stores.memories.list(store.id, view="full")
```

Production deployments typically create one store per end user and map user IDs to store IDs in their own database, which tells you whose store to load.